An app that exports a Zoom whiteboard, checks whether the export has been generated and then downloads it touches three endpoints but only two scope names. Creating the export takes `whiteboard:write:export` or `whiteboard:write:export:admin`. Checking generation status and downloading the result share one pair, `whiteboard:read:export` and `whiteboard:read:export:admin`. This mapping of endpoints to granular OAuth scopes comes from granular-scopes.md, which sits in the oauth skill of the partner-built Zoom plugin in Anthropic's knowledge-work-plugins GitHub repository.